`api.anthropic.com` is a required egress host for a Claude Code self-hosted environment that has no self-hosted Agent Proxy. Runners, which execute cloud sessions inside your network, reach it on port 443 over HTTPS, and over WSS for Anthropic-managed git. It carries the runner control plane and session streaming, model inference, feature flags, product analytics, JWKS key fetches and commit signing. When `--use-anthropic-git-proxy` is set, Anthropic-managed git goes through it too. Self-hosted environments are in public beta for Team and Enterprise plans.